**The Claude Console handles changes that Terraform can't**

The Claude Console is required for certain organization changes, no matter which credential the Anthropic Terraform provider holds. A token with the `org:admin` scope manages service accounts, federation issuers and federation rules on the Claude API, but it doesn't unlock everything. One example is managing a federation rule that grants `org:admin`, which has to be done in the Console. That case is one of several such changes, not the whole list.